**From 31 messages to 1**

Thirty-one messages had accumulated by turn 16 of a five-ticket customer service run, and that turn sent 4,934 input tokens to Claude. What remained afterward was a single message holding a `<summary>` of the work done so far. The run appeared in the Claude Cookbook's November 24, 2025 tutorial and used `client.beta.messages.tool_runner` from the Anthropic Python SDK. The collapse was the first automatic context compaction of the run, set up with `compaction_control={"enabled": True, "context_token_threshold": 5000}`.